Default thinking block retention on the Claude API is set per model. When an application sends thinking blocks back, the model determines which ones remain in the context, so the developer has no need to delete any. Claude Opus 5.6, for instance, keeps thinking from all earlier turns, while Claude Haiku 4.5 keeps only the turn in progress. Thinking block clearing changes the default in either direction, and it covers progress updates too.